Grace, a data analyst, wrote a small shell utility that her Claude Code plugin's instructions depend on. Her setup notes tell each colleague to copy the script somewhere and edit their shell profile, and half of them skip that step.

The plugin's `bin/` folder is how a Claude Code plugin ships a command-line tool. While the plugin is enabled, Claude Code puts `bin/` on the `PATH` of the shell it runs commands in. Claude, or a skill's instructions, can then run the tool by name without the user installing anything.

An executable called `hello-plugin` in `bin/` shows the shape:

```bash
#!/bin/bash
echo "hello from my-plugin"
```

With it in place, `hello-plugin` is a command Claude can run. The `PATH` entry applies to the shell Claude Code runs commands in, and it holds while the plugin is enabled. Grace moves her utility into `bin/` and refers to it by name.